An administrator clears out an old agent session on a self-hosted Claude Managed Agents server and wonders whether the assessment of that session's risky behavior went with it. It did not. The review remains in your database after the session is deleted, which is how risk detection retains its reviews.